Rejecting badly signed or stale webhook deliveries from Claude Managed Agents (beta) takes one SDK call. All deliveries come with the `webhook-id`, `webhook-timestamp`, and `webhook-signature` headers, and a helper checks the signature while also parsing the event. A bad signature, or a payload older than 5 minutes, results in an error. C# is the one SDK without this helper; Go calls it `Unwrap()`, Rust calls it `verify()`, and the other SDKs call it `unwrap()`.